At a camera-rental business, a single backend builds one HTTP connection layer and uses it for stock lookups, shipping quotes and Claude-written product blurbs. Upgrading to the `anthropic` Python SDK 1.x seems to force a split, with one version of that layer for Claude and another for everything else.

The split is avoidable. SDK 1.x needs its clients and transports to come from `httpx2`, the API-compatible fork of `httpx`. When an application shares clients, transports or exception types between the SDK and other `httpx` code, the preferred route is `httpx2.alias_httpx()` rather than editing imports module by module. It makes `import httpx` resolve to `httpx2`, and `import httpcore` to `httpcore2`, across the process.

```python
import httpx2

httpx2.alias_httpx()
```

These lines open the entry point, ahead of any `httpx` or `httpcore` import, because a late call raises `RuntimeError`. Libraries do not get this option and edit their imports.